A meeting-notes product calls Claude Opus 4.6 through a third-party framework, and its developer needs the summaries marked as AI-generated. He searches his own code for sampling options, finds none, and considers the job done.

His code isn't the only place those options can come from. A framework or client library might set `temperature`, `top_p`, or `top_k` on his behalf. On Claude Opus 4.6, a non-default value for any of them means the output might not carry Anthropic's text watermark, the mark that identifies text from supported Claude models as AI-generated. He should check the framework's settings, inspect the request body it actually sends, and remove whichever of the three parameters it sets. The same check applies on Claude Sonnet 4.6, Claude Opus 4.5, Claude Sonnet 4.5, Claude Haiku 4.5, and Claude Opus 3 (model access on request).